A budget for measuring may be too small to run every set of latency changes on every model x effort x thinking configuration of a Claude API workload. Reduce the list of changes before the list of configurations, holding on to the biggest measured effects and to anything that shifted the second wait (the one watched alongside the chosen wait). If configurations must then be trimmed, protect the leader at today's cost or below and the leader within the cost limit. This is the order for cutting combinations in a measured latency search.